A student team is building a campus lost-and-found app in Java and wants AI-written item listings. Before Saturday's work session, Wendell must tell everyone what to install so that nobody loses the morning to setup.

To follow the Claude API quickstart with the Anthropic Java SDK, each machine needs two things: a JDK at version 25 or later, and one build tool on the `PATH`, either Gradle or Maven. There's no need for both.

The project layout is small. One command creates the folder with a Java source directory inside and moves into it:

```bash
mkdir -p claude-quickstart/src/main/java && cd claude-quickstart
```

Next comes a build file, `build.gradle.kts` for Gradle or `pom.xml` for Maven. The program itself, `QuickStart.java`, is saved in `src/main/java/`. Wendell's message to the team lists the JDK version, the choice of build tool and that command.